The Early Reachability Audit is stage 2 of the attack-surface-analysis skill in the Claude Security plugin for Claude Code, and its role is configuration-independent identification. It maps sensitive code reachable early, meaning before authentication, without victim interaction or before a gating protocol state transition, whatever options are set. Stage 1 deals with what the default configuration reaches and gates what default functionality does not use. Stage 3 examines how non-default configuration combinations interact, either by silently disabling enforcement or by leaving accepted-but-inconsistent state.